"Add another account" is the option in Claude for connecting an additional Google account. It is reached through Customize: the user opens Gmail, Google Calendar, or Google Drive there and then chooses Add another account. The option belongs to Claude's multiple-account support for those three Google services, which is in beta on the Free, Pro, and Max plans.